**Q: I manage an engineering org that uses Claude Code, and leadership wants a dashboard showing how much developers actually use it. Is there a way to pull those numbers programmatically?**

Yes. The Claude API has a beta endpoint for this, Get Claude Code Usage Report:

```
GET /v1/organizations/usage_report/claude_code
```

It retrieves usage metrics for the Claude Code users in your organization, aggregated by day. Its purpose is to let organizations analyze developer productivity and build custom dashboards. Each record covers one UTC day and includes figures such as session counts, commits and pull requests created through Claude Code, lines of code added and removed, and token usage with estimated cost per model. Call it for the days you care about and load the records into your dashboard.